Which key authorizes a change to a Claude Tag Bundle's credentials? It is an Enterprise Admin API key, sent together with the Claude Tag API headers. That holds whether the call adds, lists, reads, updates or deletes a credential. All of those calls in the Claude Tag API (beta, for Claude Enterprise organizations only) go to a URL that begins with this prefix:

```
https://api.anthropic.com/v1/organizations/claude_tag/bundles/{bundle_id}
```